**Streaming works on my laptop, but on staging the Claude events all land in one lump at the end. Same PHP code. What should I check?**

Compare the HTTP clients installed in the two environments. The Anthropic PHP SDK uses a PSR-18 client (the PHP standard for HTTP clients) that it discovers automatically. If that client buffers the response body, the `foreach` loop over `createStream` yields every event at once when the response finishes.

There are two fixes. One is to install Guzzle, which the SDK configures for streaming automatically when it is the discovered client:

```bash
composer require "anthropic-ai/sdk" "guzzlehttp/guzzle:^7"
```

The other is to pass a streaming-capable PSR-18 client in the `streamingTransporter` request option, as in `RequestOptions::with(streamingTransporter: $myStreamingClient)`.